**Exercises: relative coordinates from Claude's vision output (Python)**

The Claude API reports positions as pixels in the image after resizing. The first function below computes that resized size, and the second converts a returned point to values between 0 and 1. The defaults suit standard-tier models; high-resolution-tier models take `max_edge=2576` and `max_tokens=4784`.

```python
import math


def resized_size(width, height, max_edge=1568, max_tokens=1568):
    def fits(w, h):
        return (
            math.ceil(w / 28) * 28 <= max_edge
            and math.ceil(h / 28) * 28 <= max_edge
            and math.ceil(w / 28) * math.ceil(h / 28) <= max_tokens
        )

    if fits(width, height):
        return (width, height)
    if height > width:
        resized_h, resized_w = resized_size(height, width, max_edge, max_tokens)
        return (resized_w, resized_h)
    aspect_ratio = width / height
    lo, hi = 1, width
    while lo + 1 < hi:
        mid = (lo + hi) // 2
        if fits(mid, max(round(mid / aspect_ratio), 1)):
            lo = mid
        else:
            hi = mid
    return (lo, max(round(lo / aspect_ratio), 1))


def to_relative_coordinates(
    x, y, original_width, original_height, max_edge=1568, max_tokens=1568
):
    resized_w, resized_h = resized_size(
        original_width, original_height, max_edge, max_tokens
    )
    return (x / resized_w, y / resized_h)
```

**1.** You upload an A4 page image of 1075x1520 pixels to a standard-tier model. Which dimensions do you pass to `to_relative_coordinates`?
*Answer:* Pass 1075 and 1520, the size of the upload. The function works out internally that Claude processed 924x1307.

**2.** Claude places a table corner at (462, 653.5). Where is it on the upload?
*Answer:* Dividing 462 by 924 and 653.5 by 1307 gives 0.5 on both axes, and multiplying back gives (537.5, 760.0):

```python
rel_x, rel_y = to_relative_coordinates(462, 653.5, 1075, 1520)
print((rel_x * 1075, rel_y * 1520))  # (537.5, 760.0)
```

**3.** The same page arrives as a PDF upload. What do you pass as `original_width` and `original_height`?
*Answer:* No valid values exist. The method depends on knowing the uploaded image's pixel dimensions, and the server rasterizes PDF pages at sizes outside your control. Rasterize the page to an image yourself and resize it before sending.